An agent loop that never ends could run up unexpected Claude API costs. In computer use, the loop of Claude requesting actions and the application returning results normally finishes when a response asks for no tools, which marks the task complete. As protection for cases where that doesn't happen, the example Python SDK function `sampling_loop(model, messages, max_iterations=10)` also stops after a fixed number of passes through `for _ in range(max_iterations)`. That bound is 10 unless the caller passes another value for `max_iterations`.